# Three capabilities compared: incidents, flags and pager in the On-Call Kit

The `STACK.md` template in Anthropic's On-Call Kit (anthropics/oncall-kit) binds capabilities, meaning the kinds of tool that the kit's skills rely on, to a team's connections. Three of them show how differently a binding can be described.

| | `incidents` | `flags` | `pager` |
|---|---|---|---|
| Bound to | Where incident records live | The feature-flag tool | A pager connection, e.g. PagerDuty |
| Placeholder notes | How a human opens an incident | Flag changes are timeline events; ramp-downs are plans | Service and escalation policy names |

**`incidents` is a choice of location.** Unless the team keeps its records elsewhere, they are threads in the on-call channel, which is the template's default. Per-incident channels, pager incidents and tickets are the other options. The notes capture the human step that opens an incident, with a "🔴 INC:" thread as the example.

**`flags` is a source of evidence.** Like every other binding, it is read-only. A flag change appears as an event on the triage timeline, and any ramp-down is written up as a plan whose execution is left to humans.

**`pager` illustrates absence.** The template has a Gaps section for unbound capabilities and the degradation that each causes, and it uses the pager as its example. With no `pager` connected, the paging routine is skipped. Page-severity incidents then fall back to an @-mention of the escalation contact, following `ONCALL.md`.